**`server.config` and unknown settings**

`server.config`, in the server values file, is where settings live for self-hosted Claude Managed Agents on Kubernetes. It's the place to look on that platform when the log shows a message such as `'server' has invalid keys: {setting}`. The message means the release you're starting has no setting by that name. Delete the setting it names and run the same command again.